**Q: Any way to export a list of Claude accounts on our domain? Ideally something I can drop into a spreadsheet or a script.**

The "Domain memberships" view covers both needs. It shows the existing Claude and Console accounts associated with your organization's verified domains, and its details can be downloaded in CSV or JSON format. You'll find the "Domain memberships" option in the Domains section, which sits in two places: Organization and access in Claude (claude.ai/admin-settings/organization) and Identity and access in Claude Console (platform.claude.com/settings/identity). CSV suits the spreadsheet and JSON suits the script. You can also review the information on screen without downloading anything.